Before proposing company-wide Claude Code rules, an IT coordinator at an architecture firm wants a checklist of what must be in place, so the network team and the account holder can be asked once.

The feature she is planning for is server-managed settings, which deliver central Claude Code configuration from Anthropic's servers. It has three requirements:

* The organization is on a Claude for Teams or Claude for Enterprise plan.
* The person who views and edits the configuration holds the Owner or Primary Owner role in the Claude organization.
* There is network access to `api.anthropic.com`.

Her questions follow from that list. She asks the account holder which plan the firm has and who its Owners are, and she asks the network team to confirm that `api.anthropic.com` is reachable. An Owner then works from **Organization settings > Claude Code > Managed settings** in the claude.ai console.